An authorized agent could spoof its network identity to your services if headers like `X-Forwarded-For`, `X-Real-IP` or `Forwarded` traveled through a proxy on its credentialed connection. The Claude Tag Custom Gateway sample (anthropics/claude-tag-wif-gateway-sample) prevents this by not forwarding such caller-supplied trust context. It also keeps the Claude Tag token away from downstream services by swapping the `Authorization` header for the downstream credential. The mechanism is a request header allowlist that passes through `Accept`, `Accept-Language` and `Content-Type`.